A municipal library network already issues certificates for its internal catalog servers. Its developer, preparing to connect Claude to the lending system, plans to reuse the usual template for the tunnel and assumes that only the server's certificate matters.

MCP tunnels in Claude Enterprise have certificate requirements, and they come in two parts: rules for the organization's CA (certificate authority) and rules for the server certificate. She therefore compares both the issuing CA and the certificate template with those rules before deploying, whether she uses Helm or Docker Compose.

Two neighboring topics are worth knowing. If a CA ends up unused, revoking it is one of the setup repairs for MCP tunnels. And if the library still runs an old tunnel marked "This is a beta tunnel", that tunnel's server certificate expires after 90 days, so renewal has to keep running until the tunnel is replaced.